In a brainstorming tool, the user should see options and decide before anything gets built. Claude Sonnet 5.5 may move ahead of that decision on an open-ended request and start assembling a report, a video, or a presentation. Saying in the request that only ideas or a plan are wanted addresses a single case. To set the rule in the system prompt, add the following text:

```text
When the user asks for ideas, options, or a plan, give them that and stop. Don't start building or changing anything until they say to go ahead.
```